A game studio runs a Rust backend that generates character dialogue with Claude Opus 4.6 on Amazon Bedrock's `bedrock-runtime` endpoint. Its servers hold a token and no AWS keys. The Anthropic Rust SDK supports this through bearer token authentication: call `.auth()` on the builder with `bedrock::Auth::ApiKey`, then set the region.

One more line matters for this model. Claude models numbered 4.6 or lower require the default header `anthropic-version` set to `bedrock-2023-05-31`. They don't support API version `2026-10-21` on Bedrock, and requests that send it can return a 400 error.

```rust
use anthropic::platforms::bedrock;

let client = bedrock::ClientBuilder::from_env()
    .auth(bedrock::Auth::ApiKey("your-bearer-token".into()))
    .region("us-west-2")
    // Required for models numbered 4.6 or lower
    .default_header("anthropic-version", "bedrock-2023-05-31")
    .build()?;
```

The studio then uses the model ID `us.anthropic.claude-opus-4-6-v1` and sends requests with `client.messages().create(params).await?`.